**Finding out who changed a memory**

To learn who made a particular change to a memory in a Claude API memory store (beta), look at the memory's history. That history grows by one entry for each change, so three changes to a memory produce three entries. An entry captures one change and the actor responsible for it. Such an entry is called a memory version, and the API represents it as a `BetaManagedAgentsMemoryVersion` object.